**`tool_result` blocks when preparing a Resumable Messages turn**

A `tool_result` block answers a `tool_use` block, which is Claude's call to a tool. In Resumable Messages, a Claude Platform beta, this matters when you continue an unfinished turn with a new `user` message and no resumption token. Put one `tool_result` for each `tool_use` block at the start of that `user` message, apart from skipped calls. After a refusal, don't run the calls, and send error results for them.